A research assistant is ready to extract diagnoses from clinic notes but has no tool set up for looking up one of the code systems her schema refers to. She asks whether she must wait. Under the clinical-note-extract skill in Anthropic's anthropics/healthcare repository, she can go ahead.

The skill's prerequisites are connectors for whatever `check.via` values the extraction schema names. A field's `check` says how it will be validated, and for a terminology check `via` identifies the connector that performs the lookup. A missing connector does not block extraction. The affected fields stay unvalidated, with terminology fields receiving:

```
code_status: "unvalidated"
```

The report names them, so the gap is visible. She gets her extracted values and spans now, along with a statement of which ones have not been checked against a terminology.